**Change** reopens the protected health information (PHI) question for a linked organization that doesn't process PHI yet has no access to Enterprise Frontier Safeguards (EFS, beta on Claude Platform). Click it at the end of the Verification Portal's **Enterprise Frontier Safeguards** page, or ask your account team if it or the question is missing. Confirming no PHI creates a record that only Anthropic support can remove. A company with a Business Associate Agreement (BAA) and Legacy Zero Data Retention (ZDR) must not answer **No** for its current organization, which might already hold PHI.